**Q: Why would a company like Gumroad need an AI coding tool for people who aren't engineers?**

It comes from how Gumroad is organized. The e-commerce platform for digital creators has a flat structure, which founder and CEO Sahil Lavingia described this way: "We've pioneered a unique model where team members, including customer support staff, contribute to product development." Anthropic's case study on Gumroad says this structure fostered innovation but also created a need for tools that help non-technical staff contribute to technical tasks. If support staff are expected to help develop the product, they need some way to handle technical work. Gumroad adopted Claude, and its customer support team went on to ship code with it.